**Q: Am I right that I shouldn't trust Zoom SDK and API names to stay the same from one version to the next when shipping an iOS app?**

Yes, and the Meeting SDK iOS 5-Minute Preflight Runbook in the partner-built Zoom plugin for Claude gives the same warning. It says SDK and API names can drift by version, so current names should be validated against the docs or raw docs before release. The official docs it lists are https://developers.zoom.us/docs/meeting-sdk/ios/ and https://marketplacefront.zoom.us/sdk/meeting/ios/annotated.html. The raw docs in the repo are listed under `raw-docs/developers.zoom.us/docs/meeting-sdk/ios/` and `raw-docs/marketplacefront.zoom.us/sdk/meeting-sdk/ios/`.